**Migration runbook: a support-ticket classifier going from Opus 4.7 to Claude Opus 5, then Claude Opus 5.5**

The classifier is a TypeScript service on the Claude API. Its requests carry no `thinking` field and no effort setting.

*Stage 1: Opus 4.7 to Claude Opus 5.*

1. Expect thinking to start. On Opus 4.7, as on Opus 4.8, omitting `thinking` meant no thinking. Claude Opus 5 runs the same request with adaptive thinking, exactly as if it contained `{ type: "adaptive" }`.
2. Note the effort that now applies. With nothing set, Claude Opus 5 uses `high`.
3. To keep the classifier free of thinking, turn it off explicitly. Claude Opus 5 allows that at effort `high` or lower, and returns a 400 if `{ type: "disabled" }` comes with `xhigh` or `max`.

```typescript
const response = await client.messages.create({
  model: MODEL_ID, // Claude Opus 5
  max_tokens: 16000,
  thinking: { type: "disabled" },
  output_config: { effort: "low" },
  messages: [{ role: "user", content: "Classify this ticket: my invoice is missing." }],
});
```

Effort lives in `output_config` at the top level of the request, next to `thinking` and not inside it. It takes `low`, `medium`, `high`, `xhigh` or `max`.

*Stage 2: Claude Opus 5 to Claude Opus 5.5.*

4. Delete `thinking: { type: "disabled" }` before switching. Claude Opus 5.5 answers it with a 400 at every effort level, and so do Claude Opus 5.6 and Claude Sonnet 5.6.
5. Review calls elsewhere in the service that rely on the default effort. They ran at `high` on Claude Opus 5 and will run at `medium` on Claude Opus 5.5. The `medium` default also holds for Claude Opus 5.6 and Claude Sonnet 5.6. Add `output_config: { effort: "high" }` wherever the earlier level should carry over.